# Pairing session: adding live output to a Rust study-guide tool

Mara and Dev are extending a command-line tool that uses the Claude API Rust SDK to write study guides. They already have a `client` and a `params` value for the request.

**Mara:** The guides run long, so I set `max_tokens` to 64000. Can I keep `create()`?

**Dev:** Not with the default timeout, because `create()` fails before sending for anything above 21,333. A limit that large goes through `create_stream(params)`.

**Mara:** I still need the whole message at the end, to save it.

**Dev:** Chain `accumulate()` before the `.await?`, and `final_message()` hands you the complete message. The pattern has three parts: open the stream, loop over `try_next()` printing each text delta, then await the final message.

```rust
use std::io::Write;

let params = params.max_tokens(64000);
let mut stream = client.messages().create_stream(params).accumulate().await?;
while let Some(event) = stream.try_next().await? {
    if let Some(text) = event.text_delta() {
        print!("{text}");
        std::io::stdout().flush()?;
    }
}
let message = stream.final_message().await?;
```

**Mara:** Why the `if let` around `text_delta()`?

**Dev:** It returns `Some(text)` when an event has a piece of text, so the body prints only in that case.

**Mara:** And the import at the top looks unused.

**Dev:** It's there for `flush()`, which comes from `std::io::Write`. Flushing after each `print!` pushes the fragment to the terminal right away, which is what makes the output live.

**Mara:** One more thing: suppose the API errors halfway through a guide.

**Dev:** That shows up as `anthropic::StreamError::Event`, and the SDK won't retry a stream that has started.